A trivia-night hosting app shows a badge with the model's name as soon as a reply starts streaming. The badge is sometimes right after a model switch and sometimes wrong, and some streams start after a pause.

Both effects come from refusal timing in server-side fallback on the Claude API (beta, header `server-side-fallback-2026-07-01`).

When the refusal comes before any output, `message_start` names the fallback model. The first event waits until the fallback attempt starts, which can explain a pause. The `fallback` block arrives, then the answer.

When the refusal comes partway through, `message_start` has already named the requested model. The open block closes, the `fallback` block arrives, and the fallback model continues.

For the second case, the app should update the badge from `to.model` in the last `fallback` block, or from the `fallback_message` entry in the final `message_delta`.